Where does a Claude Messages API request say which remote MCP server Anthropic should connect to? Under the beta MCP connector, each server is described by one object giving the type `"url"`, the address, a name and, optionally, a token. Both of the following forms are valid:

```json
{"type": "url", "url": "https://example/sse", "name": "example-mcp"}
```

```json
{"type": "url", "url": "https://example/sse", "name": "example-mcp", "authorization_token": "<optional>"}
```

Such an object is a server connection definition, and it belongs in the array passed as `mcp_servers`.